Follow one piece of agent work through a deployment of self-hosted Claude Managed Agents and a different secret appears at each step. Your application's request to the server is authenticated by the server API key. When the agent needs the model, the server calls your inference provider, and the inference credential authenticates that call. Shell and file tools are run by a worker that takes work from the server, and its access to one environment's work queue and sessions rests on the environment key.